**Lazy authentication**

Lazy authentication lets people use an MCP server's safe tools without signing in; Claude asks them to sign in only when they use a tool that needs it. A safe tool reads only public data, changes nothing, and costs little to run. In the Claude app, the setting is **Sign in when needed**. The setup works only with OAuth, the standard in which each person signs in with their own account. It takes extra code, so choose it only if some of your users may not have an account yet.